`BearerAuthTokenProvider` is the `aws.Config` field that carries a bearer token when the Anthropic Go SDK calls Claude on Amazon Bedrock's `bedrock-runtime` endpoint. Fill it with `bedrock.NewStaticBearerTokenProvider`, set `Region`, and pass the config to `anthropic.NewClient` through `bedrock.WithConfig`. The token is used instead of AWS credentials.

```go
import (
	"github.com/anthropics/anthropic-sdk-go"
	"github.com/anthropics/anthropic-sdk-go/bedrock"
	"github.com/aws/aws-sdk-go-v2/aws"
)
// ...
	cfg := aws.Config{
		Region:                  "us-west-2",
		BearerAuthTokenProvider: bedrock.NewStaticBearerTokenProvider("your-bearer-token"),
	}
	client := anthropic.NewClient(bedrock.WithConfig(cfg))
```

Claude models numbered 4.6 or lower don't support API version `2026-10-21` on Bedrock, so use the last major SDK version before it for those models.